Copying an agent's message content straight into a new user event can fail in Claude Managed Agents (beta). If Anthropic model policy withheld part of that content, a placeholder block with no field other than its type sits in its place. Such placeholders belong only in platform-emitted content, so a user event containing one is rejected with a 400 error. The block to leave out is `{"type": "redacted"}`.